The Legal Builder Hub plugin, in Anthropic's claude-for-legal GitHub repository, has users read community skills before those skills are installed. What it displays is the raw SKILL.md file of the skill, not a summary of it. The user sees that raw text first and only then decides whether to accept the install.